Whether handing work off is worthwhile depends on its size compared with the overhead. Renaming one variable is too small to justify a round-trip and a new briefing, so the lead agent should do it directly. Comparing eight vendor manuals is different: helpers can read them in parallel in fresh context windows and return only their reports, which keeps the lead's context small. Narrow specialists, such as a read-only reviewer next to a test writer, also justify the cost. Those larger cases are what multiagent sessions in Claude Managed Agents (beta) are suited for.